# Troubleshooting: tracing or mocking tools miss Anthropic Python SDK requests

**Symptom.** An application calls the Claude API through the Anthropic Python SDK, but its HTTP instrumentation shows none of those requests, or its test mocks never intercept them. The affected tools include OpenTelemetry's `HTTPXClientInstrumentor`, Sentry's `httpx` integration, `respx` and `pytest-httpx`.

**Cause.** These tools work by patching the `httpx` package. The SDK's traffic goes through `httpx2`, an API-compatible fork, so by default the patches never see it.

**A fix that fails.** Building a client from `httpx` and passing it as the SDK's `http_client` argument does not help. The argument must be an `httpx2` client, and an `httpx` one produces a `TypeError`.

**Fix for applications.** Run the alias function once, at startup, ahead of any code that imports `httpx`:

```python
import httpx2

httpx2.alias_httpx()
```

From then on, `import httpx` yields `httpx2` throughout the process, so the tools patch the library that the SDK uses.

**If mocks still miss under `pytest`.** Check where the call is. In `conftest.py` it comes too late for `respx` and `pytest-httpx`, whose plugins have already imported `httpx` by then. Move the two lines above into a module of your own, such as `alias_plugin.py`, and have `pytest` load it first with the `-p` option:

```bash
python -m pytest -p alias_plugin
```

The general form of the command is `python -m pytest -p <module>`, where `<module>` is the name of the module that holds the call.